**Q: My skill upload fails with "Invalid frontmatter". What did I break?**

The troubleshooting chapter of Anthropic's "The Complete Guide to Building Skills for Claude" attributes that error to a YAML formatting issue. Frontmatter is the YAML block in SKILL.md that holds fields such as `name` and `description`. The guide shows two common mistakes, missing `---` delimiters and unclosed quotes:

```
# Wrong - missing delimiters
name: my-skill
description: Does things

# Wrong - unclosed quotes
name: my-skill
description: "Does things
```

In the correct form, the fields sit between an opening `---` line and a closing `---` line:

```
---
name: my-skill
description: Does things
---
```

Check that both delimiter lines are present and that every quotation mark you open is also closed.